Where Python, TypeScript, Ruby and cURL declare the Claude API's bash tool with a plain object, four other SDKs construct a typed value instead. A PHP request writes `tools: [new \Anthropic\Messages\ToolBash20250124()]`. In C#, the form is `Tools = [new ToolBash20250124()]`, using `Anthropic.Models.Messages`. Java calls `.addTool(ToolBash20250124.builder().build())` with the class from `com.anthropic.models.messages`. Go wraps a param struct in a union, as `anthropic.ToolUnionParam{OfBashTool20250124: &anthropic.ToolBash20250124Param{}}`. All four forms declare the same Anthropic-defined tool, `bash_20250124`.